**Queued sessions after a self-hosted Agent Proxy outage**

An outage of Claude Code's self-hosted Agent Proxy can leave sessions waiting in the queue. This happens on a small fixed fleet of runners once every runner has failed those sessions. The order of the fix matters: bring the proxy back or fix the certificates first, and replace a runner after that.